**I assumed cron-triggered Claude agent runs leave nothing behind once they finish, so they'd count as zero data retention. Is that right?**

No. Scheduled deployments, the beta Claude Managed Agents feature that starts agent sessions on a cron schedule, are not eligible for zero data retention (ZDR). There is one exception: self-hosted Managed Agents under Legacy ZDR. A finished run also doesn't vanish. Every run of a deployment starts a session, and sessions are stateful resources. Their transcripts stay in place until you delete them, so removing a transcript is an action you have to take yourself.